**Claude made me an Excel workbook checking a paper's stats. Is the preview in the chat the whole thing?**

No. In Claude.ai, the chat preview of a verification workbook shows its structure, and the real file holds more. Download and open the actual Excel file to find the working formulas, conditional formatting that highlights issues, dropdown filters for exploring results, and detailed calculation notes. Opening it lets you see how the verification works, and you can learn techniques from it to apply when checking other papers.